**Revocation reply format in Claude Platform OAuth**

`revoked_connection_ids` arrives in the HTTP 200 reply to a Claude Platform OAuth (beta) revocation request and names the connections that the request ended:

```json
{
  "revoked_connection_ids": ["ocon_01HV9Z"]
}
```

The array is empty when the token or ID is unknown or belongs to another app, when the connection had already ended, or when the request ended a token without ending a connection. Nothing in the reply tells these cases apart.